**Troubleshooting checklist: a manually provisioned MCP tunnel on Kubernetes**

This entry applies to MCP tunnels on Claude Platform (research preview) deployed with the Anthropic Helm chart and `setup.enabled: false`. If the deployment does not work end to end, compare your inputs with these requirements.

*Are the Secret keys exact?* You may name the two Secrets freely, but the chart reads fixed keys. The Secret named by `external.tunnelTokenSecretName` must have `tunnel-token`. The one named by `external.serverCertSecretName` must have both `tls.crt` and `tls.key`:

```bash
kubectl -n mcp-tunnel create secret generic mcp-tunnel-token \
  --from-literal=tunnel-token='eyJ...'
kubectl -n mcp-tunnel create secret generic mcp-tunnel-cert \
  --from-file=tls.crt=data/tls.crt \
  --from-file=tls.key=data/tls.key
```

*Does the server certificate cover the wildcard?* The proxy listens on plain WebSocket and uses this certificate for the inner TLS carried inside the stream. Its SAN must include `*.<tunnel-domain>`.

*Did you rely on `-copy_extensions`?* That option needs OpenSSL 3.0 or later. Sign with `openssl x509 -req`, using `-CAcreateserial -days 90 -extfile data/tls.ext`, which also works on 1.1.x. With `TUNNEL_DOMAIN` exported, create the file like this:

```bash
cat > data/tls.ext <<EOF
subjectAltName = DNS:${TUNNEL_DOMAIN},DNS:*.${TUNNEL_DOMAIN}
authorityKeyIdentifier = keyid,issuer
extendedKeyUsage = serverAuth
EOF
```

*Does the CA carry its extensions?* Distribution defaults in `openssl.cnf` may vary, so the `openssl req -x509` call should pass `-addext` for `basicConstraints=critical,CA:TRUE`, `keyUsage=critical,keyCertSign,cRLSign` and `subjectKeyIdentifier=hash`.

*Do routes point at in-cluster Services?* The `gateway.config.routes` map sends each route name to an upstream MCP server URL, as in `search: http://search-mcp.internal:8080`. Where a managed Kubernetes distribution allocates the Service CIDR outside the standard private ranges, add `gateway.config.upstream.allowed_ips`.